Validate Plugin Marketplace Archive is an endpoint of the Claude API that examines a plugin marketplace uploaded as a `.zip` of the marketplace directory. It checks whether the marketplace would synchronize into claude.ai, and it does so without connecting the marketplace or storing it. The method is POST and the path ends in `validate_archive`:

```
POST /v1/organizations/plugin_marketplaces/validate_archive
```